Every Monday, someone on a catering company's planning call ends up typing instead of talking. This week it is the head chef, who misses half the discussion about a wedding menu while trying to record who promised what.

Claude Meetings, a beta feature for Claude Team and Enterprise plans announced on November 12, 2026, takes over that job. Claude joins the Google Meet call and writes both the notes and the action items, so no one on the call has to. It appears as a visible participant, so the people on the call can see that it is there. To use it, the chef's team adds Claude to the Google Meet call. Anthropic says that before doing so, they should make sure everyone on the call is okay with being transcribed.